**What messages can the MCP tunnel cert renewal print, and what does each one mean? I'd like to alert on them. Claude Enterprise, setup-issued certificate.**

Four log lines are worth matching:

- `certificate renewal completed successfully`: the server certificate was renewed.
- `not yet due for renewal; skipping`: the certificate has more than 30 days left, so nothing was renewed.
- `setup did not finish the change to a new CA`: setup has to run before you retry. CA stands for certificate authority.
- `run init first`: same meaning, so run setup and then renew again.

The last two call for action. After setup runs, the repeated renewal skips if setup already issued a new certificate.